A legal operations manager has a long list of obligations pulled from a new AI law and wants them grouped by type, so that disclosure duties don't sit jumbled among testing duties and outright bans.

The reg-gap-analysis skill in the AI Governance plugin of Anthropic's claude-for-legal repository has Claude assign each extracted requirement one of eight categories. Transparency covers disclosures to users, employees or affected parties about AI use. Impact assessment is documentation required before deployment. Human oversight means mandatory human review, override or appeals mechanisms. Accuracy / testing takes in bias testing, accuracy documentation and validation. Governance covers registration, record-keeping and designated responsible persons. Vendor flow-down refers to obligations passed down to AI vendors or passed up from them. Prohibited practices are outright bans on specific AI capabilities or uses. Rights are what affected parties can request or invoke.